A fractional CMO reviewing a client's scattered brand documents asks what should matter most when ordering them: how new a file is, how plainly it states the voice, or who wrote it.

The discover-brand skill in Tribe AI's Brand Voice plugin for Claude Cowork answers with five ranking factors applied in order of priority. The top three are recency (weight 30%), explicitness (25%) and authority (20%). Specificity (15%) and cross-source consistency (10%) follow. They combine as:

```
final_score = (recency × 0.30) + (explicitness × 0.25) + (authority × 0.20)
            + (specificity × 0.15) + (consistency × 0.10)
```

Freshness therefore counts most, then whether a document explicitly defines the voice, then the organizational standing of its author. The result is afterwards multiplied by the trust weight of the document's category.